Continued work by the lead agent during subagent runs is a speed improvement for coding agents that use Claude Fable 5.1. The lead is the agent that hands out work, and subagents perform it. On coding tasks, allowing the lead to carry on lowers the average time to completion. The three other measures stay similar: quality, token usage, and cost. The gain is an average, because Claude Fable 5.1 still often waits for results.